When a usage limit in Claude Chat or Cowork is getting close, dropping to an older or smaller Claude model can look like the obvious move. Staying on the newer model frequently gives better results, because an older model at its high or maximum level is often beaten by a frontier model at medium or low. The recommended alternative is to keep the newer model and reduce its effort setting.